**Q: For an admin automation backend on Zoom's Rivet, my understanding is that the API call kicks things off and webhooks tell you it finished. Have I got that right, and what tends to break?**

That matches the ISV admin automation scenario in the rivet-sdk skill of the partner-built Zoom plugin (anthropics/knowledge-work-plugins). Its flow has three steps:

1. The backend receives an internal request to create or update Zoom resources.
2. Rivet endpoints wrap the REST calls.
3. Webhooks confirm the completion state.

The skill lists two risks. One is a missing `accountId` or stale S2S (server-to-server) credentials, since the service authenticates with S2S OAuth. The other is a mismatch between event and API schemas across versions.